**Q: Why is the second wait so much longer? My Claude Code error says the first attempt gave up after a few minutes, but the retry hung on for about ten.**

The two waits are set separately on purpose. When a streaming request gets no response headers, the retry waits one second less than `API_TIMEOUT_MS`, just under 10 minutes by default, so it can outlast a proxy or gateway that holds the response until generation completes. If you set `API_TIMEOUT_MS` to `0`, the retry waits 10 minutes plus one second per 32KB, or as long as the first attempt if that is longer. Amazon Bedrock is the exception to both rules: the retry uses the first attempt's deadline, and the `No response from API` message shows a single duration.